Rahul Sengottuvelu, CTO of Ramp, said on Office Hours with Boris Cherny that a team holding the correct trace in mind, meaning the steps the agent must take, can shape the agent's actual trace purely through prompts, tools and skills. His example sequence was to query one source first, then query other sources and read the code in certain repos. He also argued that model capabilities are increasing exponentially, so when something is not working yet, a team should trust that it will get there, "just ship it and wait."